A plant-identification app has a smoke test that sends Claude a question every few minutes and reports green whenever an answer comes back. Its developer treats green as proof that the company's Amazon S3 bucket is still being filled.

The test can't show that. With customer-owned storage for Enterprise Frontier Safeguards (EFS, in beta on Claude Platform), requests continue through a grace period of up to 24 hours while Anthropic is unable to write Sealed Safety Data to the bucket. Answers can look normal for most of a day of failed writes.

No fallback copy is building up elsewhere, either. Anthropic retries the writes only for a limited time, and it doesn't reroute the data to Anthropic-managed storage. A more useful check looks for new objects under `slab/` or `safeguards-data/slab/` while requests are being sent.